**Copy webhook URL** is a command in the **More options** menu of a saved GitHub Enterprise Server (GHES) connection, used during manual setup for Claude Code on Team and Enterprise plans. Claude generates the GitHub App's webhook URL when the connection is saved, so click **Add configuration** first. Then copy the URL with this command and paste it into the app's webhook settings on the GHES instance. The webhook secret set on GHES must be the same one that was typed into the manual setup form.